**What do I do about a false positive from the plugin scan?**

*I'm a regular member of a Claude Enterprise organization. The security scan blocked a plugin I wrote, and I'm confident it does nothing harmful. How do I get it through?*

Ask someone in your organization who can allow the version past the scan. That means an Owner, a Primary Owner, or a person whose custom role has **Libraries** set to **Can manage**. They should read the files first, since allowing a version affects everyone in the organization with access to it. Not every result is eligible: some can't be allowed at all. Uploading the unchanged files again won't clear the block, because the scan returns the same result for them. The same route applies to a blocked skill.